Claude's "first draft" capability shortened the path from idea to working app on Base44, the natural language app builder, according to Anthropic's case study. The time went from multi-day development cycles to same-day deployment. Anthropic's write-up sums up the change as hours instead of weeks. On Base44, the team selected Claude Sonnet as the default model for app generation.